# Plan review: first role mappings for a Claude for Government organization

An organization owner submitted this plan for the **Group mappings** page, where directory groups are mapped to roles. A role controls whether a user can access the organization admin portal. The group names are examples.

> 1. Map the all-staff group to **User**.
> 2. Map a group holding two of our four Owners to **Owner**.
> 3. Map the leadership group to Primary Owner.

**Step 1: drop it.** The mapping is unnecessary. As long as the organization has no group-to-role mapping, members keep their roles unless a rule moves them to another organization. Once a single role mapping exists, every member linked to the directory, apart from a Primary Owner, gets their mapped role, or **User** when none of their groups is mapped. The step is also risky. When someone belongs to several role-mapped groups, an order that you can't see or change decides, and **User** can win over **Owner**. An all-staff group includes your Owners. The tenant's group priority settles conflicts between seat tier mappings, not between roles.

**Step 2: widen the group and do it first.** The first role mapping should be a group that holds all your Owners, mapped to **Owner**. The two Owners left out here can lose access to the portal.

**Step 3: not possible.** No group can be mapped to Primary Owner. Grant that role on the **Users** page. Provisioning treats it separately in other ways too: it will not demote or deactivate a Primary Owner, and it will not deactivate the tenant's only active tenant administrator.

**Revised plan:** put all four Owners in one directory group, map that group to **Owner**, and leave **User** unmapped.